Customers of a résumé-builder site complain about slow previews, and the developer wants one timeline from button click to model reply. Her dashboard instead shows Claude's spans in separate traces, detached from her web requests.

That is the default for OpenTelemetry spans from the Claude API: they sit in their own traces. To nest them under an application's spans, the request must carry trace context, which the API reads from the W3C `traceparent` header. With the Anthropic SDK, she sets up SDK tracing and makes the call inside one of her spans. With another client, she copies the current span's context into the request headers.

The header also carries a sampled flag. If that flag is off, the Claude API doesn't emit the request's span or the spans under it, so unsampled requests leave no API spans to find.